`hasattr(scvi.model.SCVI, 'setup_anndata')` is the test that the Bio-Research plugin's scvi-tools environment reference uses to tell which API is installed. A true result is treated as the scvi-tools 1.x API. A false result triggers a warning that the deprecated 0.x API is in use and that the package should be upgraded.

```python
import scvi

if hasattr(scvi.model.SCVI, 'setup_anndata'):
    print("Using scvi-tools 1.x API")
else:
    print("WARNING: Using deprecated 0.x API - please upgrade")
```